Five helper agents in a grant-writing assistant each draft one part of an application. The applicant drops the outreach part, so that helper should stop while the other four keep writing.

Claude Managed Agents (beta) runs each subagent of a multiagent session in its own thread, and `user.interrupt` can be aimed at one of them by including its `session_thread_id`. In Python, with `outreach_thread_id` holding that helper's thread ID:

```python
client.beta.sessions.events.send(
    session.id,
    events=[{
        "type": "user.interrupt",
        "session_thread_id": outreach_thread_id,
    }],
)
```

Leaving the field out would interrupt all non-archived threads, the primary one too. There is a caution for agents with dynamic workflows enabled: naming the primary thread does not spare open workflow runs. That interrupt affects those runs and their threads just as an interrupt with no `session_thread_id` does.